Sorting text or data into classes, improving Claude's responses with outside knowledge, and summarizing text are three tasks that each have a folder in the Claude Cookbooks: `capabilities/classification`, `capabilities/retrieval_augmented_generation` and `capabilities/summarization`. The second technique is known as retrieval augmented generation. The README of anthropics/claude-cookbooks groups all three under the category named Capabilities.